`audience` is a field in the `match` object of a Claude federation rule, the Workload Identity Federation (WIF) resource that maps incoming tokens to an Anthropic service account. For AWS STS tokens, it matches the audience that the workload passes when it calls `GetWebIdentityToken`. Anthropic's example rule for AWS sets it to `https://api.anthropic.com`, next to the role ARN in `subject_prefix`:

```json
"match": {
  "subject_prefix": "arn:aws:iam::123456789012:role/inference-worker",
  "audience": "https://api.anthropic.com"
}
```